**I'm new to using Claude at work. What day-to-day jobs is the Flourish connection supposed to help an advisor with?**

The Flourish Financial listing in the Claude marketplace names three. It says that connecting Flourish with Claude can accelerate routine analysis, streamline client meeting prep and support recurring tasks. These are the listing's own claims about the benefit to financial advisors. The connection is made through the Flourish MCP Server, which the listing says lets an advisor access client details, manage invitations and review account information from within Claude.